For a brewery's recipe-scaling assistant, a contractor created a fresh Vertex project whose first Claude call came in October 2026. Requests that replay reasoning over an edited history return 400 there, although an older test project from spring 2026 let the same requests through.

The error comes from preserved thinking's prefix check, which verifies that the conversation before a replayed `thinking` block is unchanged, and `prefix_mismatch_behavior` is unset. On Bedrock and Vertex, the 400 applies to accounts and projects that first used Claude there on or after August 31, 2026. Earlier ones might or might not get it, so the spring project proves nothing. This rule covers models other than Claude Opus 5.6, Claude Sonnet 5.6, Claude Fable 5.2, Claude Mythos 5.2 and Claude Mythos 5.1.

Remove the history edits, or set the field explicitly in both projects.